**Our account manager says they've already granted us EFS, but a sister company's portal shows Apply. Why are we on different tracks?**

Enterprise Frontier Safeguards (EFS, in beta) goes only to eligible organizations, and the two of you are at different stages. An organization that Anthropic hasn't approved must apply for EFS first; the **Apply** button on the Verification Portal's **Enterprise Frontier Safeguards** card signals that step. Because your Anthropic account team has already given your organization access, you can skip accepting the terms on Claude Platform on AWS. Having access doesn't switch EFS on anywhere, so you still need to add your bucket and turn EFS on for a workspace.